**What do I install and run to create the agent and environment for the claude-quickstarts webhook-demo?**

You need two tools: the `ant` CLI at version 2.0 or later, and `jq`. With those in place, go to `managed-agents/self-hosted-sandboxes/webhook-demo/` in anthropics/claude-quickstarts and run:

```sh
ant apply .
```

The command first shows the plan. Once you approve it, it creates both resources, the agent from `agents/webhook-demo.md` and the self-hosted environment from `environments/webhook-demo.yaml`, and records their IDs in `claude-lock.json`. `jq` is what you use afterwards to read the environment ID out of that file. Run the command from `webhook-demo/` itself and not from the parent directory, where it would also create other demos' resources.